**How to ask Claude for personas and journey maps**

To learn where different customers struggle, first tell Claude what you want to understand about them. Next, ask for data-driven personas with journey maps, which trace each customer type's path and mark the points of difficulty. Useful additions are a request for an interactive, professionally designed artifact, a list of what it should show (journey, goals, frustrations, real customer quotes), and a direction to analyze thoroughly, outline carefully and validate the work. The sample customer persona prompt on Claude Academy follows this pattern.